**Where to control which models a user gets**

To decide which models an agency's Claude Desktop users can access, look to Claude for Government and leave the device configuration profile alone. The control for this is the seat tier. The profile that a device management system such as Intune or Jamf pushes requires no edit when models arrive or retire, although a given model can need a newer Claude Desktop version.